On a freelancer marketplace with a TypeScript backend, most users submit a single client contract, while agencies submit whole folders. One agent should cover both without the developer writing fan-out code.

Claude Managed Agents (beta) offers dynamic workflows for this. The agent can start a workflow run, in which the server carries out a program the agent wrote that runs many agents in phases.

```typescript
const agent = await client.beta.agents.create({
  name: "Contract Reviewer",
  model: "claude-opus-5-6",
  system: "You review contracts. When you're asked to review more than a few contracts, start a workflow run that reads them in parallel and combines the findings. Review one or two contracts yourself, without a run.",
  tools: [{
    type: "agent_toolset_20260401",
    default_config: { permission_policy: { type: "auto" } },
    configs: [{ name: "web_fetch", enabled: false }, { name: "web_search", enabled: false }],
  }],
  multiagent: { type: "multiagent_20261001", workflows: { type: "enabled" } },
});
```

The `system` prompt draws the line between single uploads and folders. If an older TypeScript SDK rejects the `multiagent` block, upgrade it instead of casting. Sessions need a budget because each agent in a run uses tokens, and the type is unavailable on Amazon Bedrock.